**Q: Client libraries and test setup for the example session stores in the TypeScript Agent SDK?**

Each reference `SessionStore` adapter in the Claude Agent SDK for TypeScript (a `SessionStore` holds session transcripts in an external backend) uses one client library:

- S3 uses `@aws-sdk/client-s3`. Its unit tests run against an in-process mock, and its live tests are gated by the `SESSION_STORE_S3_*` environment variables.
- Redis uses `ioredis`. Its unit tests also use an in-process mock, and its live tests are gated by `SESSION_STORE_REDIS_URL`.
- Postgres uses `pg`. Its unit tests cover the constructor only, and its live tests are gated by `SESSION_STORE_POSTGRES_URL`.

Postgres is the one to watch. A passing unit run there checks little beyond construction, so set the URL and run the live tests against a real database. All three adapters are reference code, not production-maintained packages.